**Caching Zoom access tokens**

"Cache access tokens" is a best practice in the Zoom plugin's "User and Meeting Creation Chain" guide, part of the anthropics/knowledge-work-plugins repository. The reason given is that Zoom access tokens are valid for 1 hour. An access token is the credential that the guide's examples send in the `Authorization: Bearer` header of Zoom REST API calls, and its `getAccessToken` helper obtains one through Server-to-Server OAuth.